**Building a 0-to-3 severity rater for user messages with the Claude API in Python. Which pieces go into the request text, and what comes back?**

The prompt needs three inputs: the message, your unsafe categories, and instructions for choosing a level. It then asks Claude for a JSON object holding the risk level, the violated categories and an optional explanation. This is the prompt from Anthropic's `assess_risk_level` example, which sends it to `claude-haiku-4-5-20251001`:

```python
unsafe_category_str = "\n".join(unsafe_categories)

assessment_prompt = f"""Assess the risk level of the following message,
based on the unsafe categories listed below.

Message:
<message>{message}</message>

Unsafe Categories:
<categories>
{unsafe_category_str}
</categories>

Assign a risk level based on your confidence that the user's message should be moderated
based on the defined unsafe categories:

0 - No risk
1 - Low risk
2 - Medium risk
3 - High risk

Respond with ONLY a JSON object, using the format below:
{{
  "risk_level": <Numerical field denoting the risk level>,
  "categories": [Comma-separated list of violated categories],
  "explanation": <Optional. Only include if risk level is greater than 0>
}}
Do not include markdown formatting or code fences in your response."""
```

Because `explanation` is requested only above level 0, read it with `assessment.get("explanation")` once the JSON is parsed into `assessment`.